Pylon appears in the Claude Marketplace on claude.com, at claude.com/marketplace/plugins/pylon, with the short description "Search and manage Pylon support issues." Pylon is a customer support platform, and the integration lets a user reach that platform directly from Claude. The listing names three things that a user can do with customer issues through this access: search them, manage them, and resolve them.